One subscriber of a network-diagnostics tool suddenly can't get answers from its Claude-powered helper, while everyone else can. On the same day, the vendor finds a report from Anthropic about that subscriber's messages and hasn't yet finished looking into it.

This pattern fits a narrow suspension under Enterprise Frontier Safeguards (beta). In the rare case that automated safety monitoring finds clear, intentional harm, Anthropic can suspend access to limit further harm while the organization investigates. The suspension doesn't have to cover the whole organization: it can be as narrow as one user or user profile.

The report is a Safety Case, and it can name the user profile if the vendor sends one with its messages. A workspace that sends messages with a user profile needs a Case bucket, the cloud storage where Anthropic writes readable Safety Cases. Without one, no Safety Cases arrive for those messages.